`Access to this model requires an access grant your request does not have.` is the message of a rare kind of 403 Forbidden response from the Claude API. It means that the request got through the API's own access check and was then denied by the model server. The wording of the message identifies this cause among the others that share the 403 status.